Keeping OkHttp separate from the core logic is what lets the Anthropic Java SDK accept a different HTTP client for Claude API calls while leaving unneeded libraries out of the build. The separation follows artifact boundaries. Everything that relies on OkHttp sits in `anthropic-java-client-okhttp`, and the logic that works without it sits in `anthropic-java-core`. A third artifact adds no logic and simply depends on both and surfaces their APIs. That combining artifact is `anthropic-java`.